**Q: Users of my Claude-powered writing assistant stare at a blank box before any words show up. Once text is flowing they're happy. Where should I look?**

Start with how much uncached input each request carries. The blank-box period is time to first token (TTFT), the gap between sending a request and receiving the first piece of the reply. On the Claude API, every uncached input token adds to TTFT, and it does so on every call that sends that token. An unused block of instructions therefore slows each request that includes it uncached.

Since the first-token wait is the one your users feel, giving Claude less to read is a real latency lever for you. The size of the gain depends on the model, workload, load and network, so measure it and check quality on an eval.